**Self-test: similar platform names, different OpenTelemetry coverage for Claude**

OpenTelemetry (OTel) is the vendor-neutral standard with which the Claude API and the Anthropic SDK trace Messages API requests, tool uses and Managed Agents sessions. Decide whether each statement is true or false before you read the answer.

**1. "Every way of running Claude on AWS has the same tracing support."**
False. Claude Platform on AWS covers the Messages API and Managed Agents. Amazon Bedrock and Amazon Bedrock (bedrock-runtime) list the Messages API only.

**2. "On Claude Platform on AWS, Managed Agents tracing is limited to the newest models."**
False. Tracing on Claude Platform on AWS is available on all models, for Managed Agents as well as for the Messages API.

**3. "Knowing that a service runs on Google Cloud tells you whether Managed Agents tracing is supported."**
False. You also need to know who manages the offering. The Anthropic managed offering supports both APIs, while the Google managed offering lists only the Messages API.

**4. "Claude Models on Google Cloud (Anthropic managed) can trace both a Messages API request and a Managed Agents session."**
True. OpenTelemetry is available there for both APIs, on all models.

**5. "Claude Models on Google Cloud (Google managed) has no OpenTelemetry support."**
False. It supports tracing of the Messages API on all models. That is the only API listed with OpenTelemetry support on the platform.

**6. "AWS and Google Cloud each have one offering with Managed Agents tracing listed."**
True. They are Claude Platform on AWS and Claude Models on Google Cloud (Anthropic managed).